# Worked example: tracing a marketplace's default installation preference

An administrator wants to know how the default installation preference of an organization marketplace changed over time. This setting applies to the marketplace's plugins that have no preference of their own. Two activity types in the Compliance API feed answer the question:

```
GET /v1/compliance/activities?activity_types[]=marketplace_created&activity_types[]=marketplace_updated
```

**Step 1: find the starting value.** The `marketplace_created` activity records an admin creating the marketplace. It includes `marketplace_id` (the marketplace's tagged ID) and may include `attestations` and `default_installation_preference`. The preference is `required`, `auto_install`, `available` or `not_available`. Suppose the field is missing here, which means the marketplace was created with no default.

**Step 2: read the changes.** Each `marketplace_updated` activity with the same `marketplace_id` is an admin's update, and its optional `updates` array lists the settings that changed. The first one contains this entry:

```json
{
  "type": "default_installation_preference",
  "previous_value": "",
  "current_value": "available"
}
```

An empty `previous_value` means the setting was not set beforehand, which agrees with step 1. A later activity contains:

```json
{
  "type": "default_installation_preference",
  "previous_value": "available",
  "current_value": ""
}
```

Here `current_value` is empty, so the setting is no longer set.

**Step 3: skip what doesn't bear on the question.** An update that changed no recorded setting, such as a sync, has an empty `updates` array. An entry's `type` can also be `unspecified`, so only entries typed `default_installation_preference` belong in this timeline.

The result is a default that was unset, became `available`, and was then unset again.